**Can I pass a number or a nested object when I fill in an MCP prompt template?**

No. In a Model Context Protocol (MCP) 2026-07-28 `prompts/get` request, the values used for templating the prompt go in the `arguments` field of `params`, and that field is typed `{ [key: string]: string }`. Every key maps to a string, so a JSON number, boolean, array or object as a value doesn't fit the type.

The field is optional, and you can leave it out when you have nothing to fill in. Multi-line content such as source code still travels as a single string. This fragment of the params passes Python code under the argument name `code`:

```json
"arguments": {
  "code": "def hello():\n    print('world')"
}
```